**I'm new to legal operations and trying to get a picture of this. What kinds of work do legal teams actually give to Claude?**

Anthropic lists seven kinds in its guide "Claude for the legal industry". It reports that legal teams are using Claude for contract review and redlining (marking up proposed changes to a document), legal research, M&A (mergers and acquisitions) diligence, privacy impact assessments, matter management, regulatory monitoring and outside counsel oversight. The list reflects what Anthropic says it is seeing among legal teams, and the company offers it as an example of agentic AI in action, meaning systems that act on the work instead of only answering questions about it.